For Stripe, the review-reputation skill in Anthropic's Small Business plugin makes two reads. It calls `GET /v1/disputes` through `stripe_api_read` for disputes created in the reporting window, taking the `reason` and `status` of each. It also calls `GET /v1/refunds` for the same window. The skill's explanation for including refunds is that a run of refunds against one product is a theme before it is a review.